**So here's my mess: Tres says our cost basis is per wallet, but the chart of accounts is laid out per asset. What will the ERP rule skill suggest?**

When the chart of accounts (CoA) structure conflicts with the cost basis mode, the TRES Finance plugin's `tres-erp-rule-suggestions` skill has Claude present three options:

1. Keep the current mode and use non-standard conditions. This works but stays misaligned.
2. Keep the current mode and create new matching accounts. This is the standard approach, and it requires CoA changes.
3. Change the cost basis strategy to match the existing CoA. The skill describes this as the cleanest alignment, with no CoA changes.

Claude is then told to confirm the inventory strategy with you before proceeding.